# Questions about the Verified checkmark on Claude connectors

**What does the checkmark next to a connector's name mean?**
It marks a Verified connector in Claude's Connectors Directory. Anthropic tested that connector's tools for quality and compatibility, and the connector satisfied the Software Directory Policy requirements when it was reviewed. That is a closer review than a Community connector receives.

**Is a Verified connector security audited?**
No. Verification is neither a security audit nor a guarantee of performance. The developer operates the connector, and its tools can change after the review is finished.

**How does a connector become Verified?**
Anthropic may move a listing into Verified review when it is flagged as highly useful to Claude users. The escalation is assessed automatically, and developers have no separate application to file. In Verified review, which is slower and higher touch, reviewers functionally test each tool.

**Does Anthropic host a Verified third-party connector or govern its data handling?**
It does neither. For any connector built by someone other than Anthropic, whatever the label, Anthropic doesn't run the servers and doesn't control how the connector handles your data. The developer chooses which tools to expose and may change them at any time.

**Can I stop thinking about prompt injection once I see the checkmark?**
Prompt injection, where planted instructions try to steer Claude, is a risk to keep in mind with every third-party connector, Verified ones included. Claude has built-in protections, and users should still stay aware of the risk.